**Appeal letters, coding validation and denial-backlog triage**

Appeal letters, coding validation and denial-backlog triage were announced as "coming next" for Anthropic's healthcare plugin, with no date attached. The condition for any component to land in the plugin, as its README states it, is passing internal evals, meaning evaluations. The plugin in question is Claude for Healthcare, which bundles skills such as `prior-auth` and `fraud-detection` in the anthropics/healthcare repository.